**Q: So what should my MCP tool actually return when the client has no elicitation support? An error?**

Return ordinary text that asks Claude to pass the question along. Elicitation is the MCP feature that shows the user a form during a tool call, and some clients don't advertise it. For those, the `build-mcp-server` skill in Anthropic's `mcp-server-dev` plugin recommends that the tool reply with instructions for Claude to relay the question to the user and then call the tool again with the user's answer. Its TypeScript example for a `delete_all` tool ends this way:

```typescript
// Fallback: return text asking Claude to relay the question
return { content: [{ type: "text", text: "Confirmation required. Please ask the user: 'Delete all items? This cannot be undone.' Then call this tool again with their answer." }] };
```